When an agreement exists in two versions, the differences can take several forms: a clause is added, removed or reworded, an amount, date or party name is altered, or sections get new numbers. The Propper e-signature plugin for Claude has a skill for reporting exactly these changes between two versions of the same agreement. Its name is compare-contract-versions.